**Filling in a low-code connector form**

An architecture studio's office manager wants Claude project activity to flow into a spreadsheet through a low-code automation tool. The tool's HTTP step has a box for custom headers, and the developer helping out wonders whether anything besides the key belongs there.

One more header does: `anthropic-version`. It should accompany every request to the Claude Enterprise Analytics API, the API that gives Claude Enterprise organizations their engagement, adoption, and cost data. Its value is one of the available versions listed on the API versions page of the Claude Platform docs.

Every request includes follow-up calls. If the flow reads `/v1/organizations/analytics/projects` in one step, reads `/v1/organizations/analytics/apps/chat/projects` in another, and loops to fetch further pages, each of those steps needs the header. Setting it once as a shared default for the connection avoids leaving it out.